**Q: I'm new to this and trying to size my requests. How much text can Claude Opus 5.5 take in and give back, and does it reason before answering?**

Three specifications answer this. Claude Opus 5.5 has a context window of 1M tokens by default; the context window is the amount of text, counted in tokens, that the model can work with in a request. Its maximum output is 128K tokens. It also has always-on adaptive thinking, which means thinking is active on every request and can't be switched off. You can still influence how deeply Opus 5.5 thinks, and the control for that is the `effort` parameter.